**Q: My understanding is that SearchFit SEO has just one agent, the one that audits your site. Am I missing any?**

You're missing two. The SearchFit SEO plugin for Claude Code includes 3 autonomous agents, each with its own job. The SEO Auditor, which is the one you have in mind, produces scored audit reports. The Content Strategist builds full content plans. The Competitor Analyzer identifies market opportunities. These three agents come in addition to the plugin's 11 auto-activating skills, such as keyword clustering and schema markup, so the agents and the skills are counted separately in its marketplace listing.